**We're moving our `ant` scripts over to Claude Platform on AWS. I assume `ant auth login` and `--base-url` carry over unchanged?**

Neither does. Three things differ when the `ant` CLI (1.42.0 or later) targets Claude Platform on AWS.

First, `ant auth login` has no role, since credentials come from the AWS default credential chain or an API key generated in the AWS Console. Second, `--base-url` and `ANTHROPIC_BASE_URL` go unused. To override the gateway URL, pass `--aws-base-url` or set `ANTHROPIC_AWS_BASE_URL`:

```sh
export ANTHROPIC_AWS_BASE_URL="<gateway-url>"
```

Third, the `ant beta:worker` command doesn't read the AWS settings, so configuring the region and workspace ID has no effect on it.